**New points where Claude Code waits for the user's permission**

Outside auto mode and bypass mode, Claude Code 2.1.323 added places where it pauses for the user. A skill's inline git commands halt in a bare-repository worktree, or in a similar folder, and go ahead only after the user allows them. The user is also asked first when Claude is about to run the `/security-review` command.